After the last version bump, a parcel-locker company found that Claude's connector pods were still pinned to the images it had built the previous quarter. Those images include the certificate of the office's outbound gateway, and they are served from the company's own registry.

An upgrade of the Claude Enterprise MCP tunnel stack keeps any digests that you pinned earlier, so custom images don't advance with the release. Two situations create work before every upgrade:

- **Private registry:** copy the new release's images into your registry first.
- **Forward proxy images:** rebuild them on the new release and pin the resulting digests. Repeat only the five steps in "Add the forward proxy's CA to the images."

The parcel-locker team has both a private registry and a forward proxy, so both tasks go ahead of the upgrade command on its calendar.